Leftover fields at a ferry operator get renamed with an `extra_` prefix and stored at the top level of each converted event, while missing fields are filled with the text "n/a". Both habits depart from Anthropic's mapping of Security posture activities from the Compliance API to the Open Cybersecurity Schema Framework (OCSF) 1.6.0.

A field with no OCSF attribute goes in the `unmapped` object under its Activity Feed name, the name it has on the activity. This includes fields that your handler does not recognize, so keep them instead of discarding them. A typical result looks like this:

```json
"unmapped": {
  "action": "attested",
  "actor": { "type": "user_actor" },
  "organization_id": "org_01JuY4bkwkH1x4PodBJaWmh2"
}
```

Where an activity field is absent or `null`, write no placeholder: leave the OCSF attribute out of the event.